**Security coverage nobody has to schedule**

One scan records a single moment, while code changes every day. Anthropic said teams told it they wanted coverage that remains current with no one scheduling it. Its answer, released October 21, 2026, was continuous monitoring in Claude Security: a deep baseline scan comes first, followed by regular scans of changes according to how risky and complex they are, which keeps the reported vulnerabilities close to the code as it currently stands.